"Post-close variance commentary" is an example Claude scheduled task that runs weekdays at 8:00 AM and calls a saved skill:

```
If a budget-vs-actuals export was added to the Close folder in SharePoint since 8:00 AM on the previous weekday, run /variance-commentary for cost center 410 and the month it covers, using that export. Make the draft a doc, in the order of commentary-template.docx. Do not send or post anything.
```

Use it only if your team doesn't treat the export as sensitive. Replace the folder and file names with ones Claude can open through your connectors.